While inspecting outgoing traffic from a podcast show-notes generator, a developer notices that no workspace id travels with the Claude requests. `ANTHROPIC_WORKSPACE_ID` is definitely set in the container, and the C# app signs in with an API key.

The API key is the condition that matters. In the Anthropic C# SDK, when the client uses an API key, setting `ANTHROPIC_WORKSPACE_ID` sends no header. To get `anthropic-workspace-id` onto requests, the app sets it in code through `ExtraHeaders`, a dictionary of headers that the client attaches to every request:

```csharp
using Anthropic.Core;

AnthropicClient client = new(new ClientOptions
{
    ExtraHeaders = new Dictionary<string, string> { ["anthropic-workspace-id"] = "wrkspc_..." },
});
```

If a client already exists, `client.WithOptions(...)` sets the same header on a copy and leaves the original as it was. Writing `new AnthropicClient { ExtraHeaders = ... }` is not an alternative, since it doesn't compile.